Claude for Word, Anthropic's Microsoft Word add-in for Pro, Max, Team, and Enterprise plans, has example prompts in four use cases. Legal contract review covers reviewing and revising contracts and counterparty redlines. Finance memo drafting covers building out investment memos and finance writeups. Document QA and consistency covers checking a document for internal consistency and quality. General document editing covers tightening or restructuring prose. In all four, tracked changes should be reviewed before they are accepted.